**Q: What exactly goes into "LOC with Claude Code"? Is every line counted, even very short ones?**

No. LOC stands for lines of code, and in the Claude Code analytics dashboard for Claude for Teams and Claude for Enterprise plans, "LOC with Claude Code" is the total across all merged pull requests of lines written with Claude Code assistance. The total includes only "effective lines," defined as lines with more than 3 characters after normalization. A line that comes to 3 characters or fewer after normalization adds nothing to the figure. Because the metric is based on merged PRs, it relies on contribution metrics, a public beta on those plans that needs your GitHub organization connected.